`ant beta:sessions create` is the `ant` CLI command that starts a Claude Managed Agents session from the shell. An agent and an environment must already exist, and their IDs go in `--agent` and `--environment-id`. The example also gives the session a title:

```bash
ant beta:sessions create \
  --agent agent_011CYm1BLqPXpQRk5khsSXrs \
  --environment-id env_01595EKxaaTTGwwY3kyXdtbs \
  --title "Summarization task"
```

Among other fields, the JSON output has the new session's `id`, such as `session_01JZCh78XvmxJjiXVy3oSi7K`, and a `status`, such as `"running"`.